The MongoDB (Self-Managed MCP) plugin in the Claude marketplace names four kinds of deployment that it supports: MongoDB Community, Enterprise Advanced, a local dev container via Atlas CLI, and Atlas clusters. Its listing gives these as the cases covered by "any MongoDB deployment", which the plugin reaches through a self-managed MongoDB MCP Server with the user's connection string.